**Video SDK sessions and Zoom RTMS signatures**

Video SDK apps authenticate to Zoom RTMS differently from what a meeting-oriented setup might assume. They use the SDK Key as `clientId` and the SDK Secret as `clientSecret`, and their webhook payloads contain `session_id` rather than `meeting_uuid`. The signature must be built on `session_id`:

```
HMAC-SHA256(sdkSecret, "sdkKey,sessionId,streamId")
```

The Zoom plugin's RTMS troubleshooting guide says signature validation fails for Video SDK sessions when an app uses the OAuth Client ID/Secret instead, or uses `meeting_uuid`.